**The doc's toolbar in Claude Docs**

The doc's toolbar sits above the text in Claude Docs and begins with the doc tabs button, which opens the list of the doc's tabs unless that list is already beside the text. Escape from the text usually lands on that button. From there, the Left arrow and Right arrow keys move between the toolbar's buttons, Home and End move to the first and last, and Return (Enter on Windows) uses a button.